**Sending Claude Cowork events to a collector**

Getting Claude Cowork events into an OpenTelemetry collector takes three pieces of information: the collector's URL, the protocol it speaks (HTTP/JSON or HTTP/protobuf), and any authentication headers it requires, a bearer token for example. Once these are saved, delivery begins right away, and the headers are encrypted at rest on Anthropic servers. A Team or Enterprise admin supplies them as the OTLP endpoint, OTLP protocol, and OTLP headers under Organization settings > Cowork.